A freight forwarder's quoting agent sends each background job's outcome the instant it arrives. A customs duty calculation, started five minutes earlier, completes just as a response comes back with `stop_reason` `pause_turn` and a carrier lookup through the MCP connector still pending.

The duty figure is a late result: the second `tool_result` for an async tool call that the application first answered with `status: "running"`. On the Claude Messages API, it should stay in the application's queue for now.

1. Send the paused response back with no `user` message after it. The API runs the pending call.
2. If the next response is paused too, do the same again.
3. After the first response that isn't paused, send the duty result.

The same order holds for a pending server tool call. The API accepts a late result alongside the paused response, but Claude might treat it as text in the other tool's output.